**Working past a Standard or Premium seat's usage limits**

Each Standard or Premium seat on a legacy seat-based Claude Enterprise plan comes with usage limits as part of its flat monthly fee. An organization may want its members to keep using Claude once they've hit those limits. An Owner can make that possible by enabling the feature called usage credits, which lets the team carry on beyond what each seat includes.